Producing a Total Addressable Market list means first sizing the audience, next sourcing companies that match ICP (ideal customer profile) filters, and then finding contacts at those companies at scale. In Deepline, a go-to-market plugin listed in the Claude marketplace, the skill that carries out this sequence is named build-tam.